An integration can find a chat still listed in Anthropic's Compliance API and yet get 404 `not_found_error` for an attachment, an artifact version or a tool-generated file from that same chat. These two results are consistent. The chat stays in the listing while its files and artifacts are usually, with some exceptions, removed alongside it, and this pattern follows from a user deleting the chat in claude.ai.